A support engineer named Dele has been told that logins are slow, but she doesn't know which parts of the application handle signing in. Searching for the word "login" returns dozens of unrelated matches. Claude Code can locate the relevant code in three prompts that build on each other. First she asks for the files:

```text
find the files that handle user authentication
```

Next she asks how those components interact:

```text
how do these authentication files work together?
```

Finally she asks for the execution flow:

```text
trace the login process from front-end to database
```

The same sequence suits any feature. Dele should be specific about what she is looking for and use the project's domain language, so if her team says "members" for users, her prompts to Claude Code should say "members" too.